**Are the version and beta headers required to archive a federation issuer?**

*I'm writing a small HTTP client to archive workload identity federation issuers. Which Anthropic-specific headers can I send, and are they mandatory?*

The Claude API's beta Archive Federation Issuer endpoint (`POST /v1/organizations/federation_issuers/{federation_issuer_id}/archive`) accepts two such headers, and both are optional. `anthropic-version` is a string, for example `2026-10-21`. `anthropic-beta` is an array of AnthropicBeta values.

```
anthropic-version: 2026-10-21
```

Authentication is separate and required. Send an OAuth access token with the `org:admin` scope as a bearer token in the `Authorization` header; an Admin API key is not accepted.